**CLI rejects my vaulted key at startup**

*I'm new to Claude Managed Agents. A command-line tool in my agent's sandbox says the API key is malformed before it even connects. The key in my vault is definitely right, so what's going on?*

Your tool is looking at a placeholder. With an `environment_variable` vault credential, the real secret never enters the sandbox. Code there sees an opaque placeholder, and substitution happens at egress, meaning after the request leaves the sandbox.

A client that validates the credential's format locally before making any network request checks that placeholder. For example, a CLI that verifies the key starts with `sk-` may fail at startup even though the stored value is valid. When a client rejects the credential before any network call, this local check is the reason.